`client-letter` is the Legal Clinic plugin's skill for routine client correspondence, built from templates. The Claude marketplace listing gives appointment confirmations, document requests and brief "we filed it" updates as examples. It names plain language, required elements and supervision routing as features of the skill. The listing also states a limit, marking the skill as "NOT substantive advice."